A strong judge is the prerequisite named in Anthropic's July 16, 2026 guide to code migrations with Claude Code. Without one, a migration has no exit condition or measure of success. The judge is the check that evaluates the code, and it must be able to evaluate the original and the target code on equal terms. Test suites written in the original language often depend on internal functions that won't exist in the target code.